Setting up a Slack channel in Claude Tag, configuring it, and later removing it can all be handled by one Terraform resource. You point it at the channel using the IDs that Slack itself assigns to the workspace and the channel, passed in an argument named `slack`. The Terraform Registry lists the resource's arguments and attributes. Access requires a Claude Enterprise organization, since the Claude Tag API is a beta limited to those. The resource is `anthropic_beta_claude_tag_slack_channel`.